**I think srt's violation monitor on Linux can fall out of step with what the sandbox enforces when folders get created mid-session. True?**

That's right. On Linux, the violation monitor of Anthropic Sandbox Runtime (srt) takes its lists at `initialize()`, while the sandbox looks at what exists each time a command is wrapped.

The gap matters for filesystem entries containing `*`, `?`, `[` or `]`, which are read as patterns and also as plain paths once the name exists on disk. If a folder such as `/work/[WIP] project` is created after `initialize()`, it counts for the commands wrapped after its creation, but the monitor does not learn of it.